**Q: Which Claude Desktop on 3P versions start sessions before the user hits send? Any local exceptions?**

An early start means the session begins while the user types the first message, so `SessionStart` hooks and MCP servers can run before anything is sent. It depends on the session type:

- **Tasks** can start early in Claude Desktop 19.56994.0 or later.
- **Code sessions** can start early in Claude Desktop 19.28495.1 or later, in a folder on the device that the user already trusts.

Two kinds of Code session still start at the first message: one with the worktree option on, and one run through a corporate launcher. No configuration key disables the early start for the others.